Plugin files sent from claude.ai chats and Cowork tasks became subject to a check that was reported in the Claude Code 2.1.323 release notes (November 12, 2026). Both products were changed to look for secret keys in a plugin file before sending it. If the file may hold a secret key, the user is asked first.